Running a Python application against a server on port 8083 of `my.test.server.example.com` means changing where the Anthropic Python SDK sends its Claude API calls. One option is to set the `ANTHROPIC_BASE_URL` environment variable. The other is to state the address in code:

```python
from anthropic import Anthropic

client = Anthropic(base_url="http://my.test.server.example.com:8083")
```

If the setup also needs a custom HTTP client, for a proxy for example, `http_client=DefaultHttpxClient(...)` goes into that same constructor call alongside the `base_url` argument.